`inference_geo` is an optional string inside the `model` configuration of a Managed Agents agent, and it sets the geographic region for model inference. When `model.inference_geo` is unset, requests fall through to the workspace's `default_inference_geo`. The setting is part of the agent object that the Claude API returns from `POST /v1/agents`. That endpoint is in beta, and calls to it must include `managed-agents-2026-04-01` in the `anthropic-beta` header.